**The scVI-Tools skill bundle for Claude: scope and audience**

Single-cell researchers who want to apply deep learning to their data can add the scVI-Tools skill bundle to Claude. Although it is called a bundle, it is a single skill. It is distributed as a ZIP file under the name scvi-tools, and it gives access to deep learning-based single-cell analysis through scvi-tools and the scVerse ecosystem.

The intended users are scientists who analyze single-cell data, a category that here includes spatial, epigenetic and scRNA data. The bundle was designed for people who want the deep learning methods of scvi-tools but would rather not work through extensive documentation to use them.

Its coverage is organized by analysis task, with named models for each task. Three of these tasks show the pattern. Batch integration is covered through scVI and scArches. Cell type annotation is covered through SCANVI and CellAssign. Multimodal data integration has two models that are matched to the kind of assay: TotalVI is the model for CITE-seq data, and MultiVI is the model for RNA+ATAC data. The bundle also extends to spatial transcriptomics deconvolution, chromatin accessibility analysis and perturbation analysis.

For every scvi-tools model that it covers, the bundle supplies three kinds of help: a step-by-step workflow, guidance on parameter tuning, and troubleshooting. A scientist who has chosen TotalVI for a CITE-seq experiment therefore finds the workflow, the tuning advice and the troubleshooting for TotalVI in the same skill that a colleague uses for scVI or SCANVI.